**One old prompt, two opposite edits**

Take a prompt from an earlier Claude generation that says little about the web page it wants but insists at length on thoroughness and frequent tool use. For a current Claude model, the short part should grow and the long part should shrink. Spell out the desired result and list the features you expect. Then trim the urging that only previous models needed, since the more proactive Claude 4.6 models might overtrigger on it. Both edits belong to the work of migrating prompts.